**Getting Claude to use the science plugins**

Diego, an agronomist, pastes in yields from fertilized and unfertilized plots and asks whether they differ. Claude replies with a general explanation and doesn't touch the research tools he added the day before.

Those tools are the Claude Science plugins (Claude Science is in beta, on paid Claude plans), and Claude decides when to use them. When it answers without them, Diego can name the feature in his message:

```
Use Claude Science to compare these two groups.
```

If he added the **Claude Science** plugin, he should ask for it in a new chat. Timing matters for one more control: if **Science** appears when he selects **+** in the message box, he selects it before sending his first message.